# Checklist for a Claude Code skill that runs PowerShell commands

A skill in Claude Code is a reusable prompt-based workflow, and it can contain `` !`command` `` blocks that run shell commands. Go through these checks when those blocks are meant for PowerShell.

**Frontmatter names the shell.** This line makes the blocks run in PowerShell:

```yaml
shell: powershell
```

**The PowerShell tool is enabled.** The frontmatter setting requires this preview tool. Where it isn't already on, set `CLAUDE_CODE_USE_POWERSHELL_TOOL=1` in the environment or under `env` in `settings.json`. The same requirement holds for `"defaultShell": "powershell"` in `settings.json`, a separate setting that routes interactive `!` commands through PowerShell.

**Exit code 1 is understood.** The searches `grep`, `rg`, `egrep`, `fgrep`, `findstr`, and `git grep` return it when nothing matches, and `git diff` returns it when files differ. The PowerShell tool can count these as normal results.

**Searches inside longer commands are examined.** Compare these two lines for a pattern that matches nothing:

```powershell
rg foo
rg foo | Out-Null
```

The first shows no error when Claude runs it in the PowerShell tool. The second shows `Error: Exit code 1`. Outside a skill, that message is harmless, because the search worked and simply found no match. Inside a skill with `shell: powershell`, a command that shows the error counts as failed. Before placing a piped `grep` or `rg` search in a block, have Claude run it against a pattern with no matches and see whether the error appears.